**Why `www.example.com` is unreachable**

An agent on Claude Managed Agents (beta) may fail to reach `www.example.com` although `example.com` appears in both of its lists. A web tool's `allowed_domains` extends a plain entry to all subdomains, but the environment treats the same entry as one exact host. Its wildcard form, `*.example.com`, has the opposite gap, covering subdomains and missing the bare domain. Add the exact host that is needed, or add both forms when the site and every subdomain are required. The list that matches exactly is the environment's `allowed_hosts`.